SAST (static application security testing), dependency scanning and code review keep their place when a team adds a tool that reasons about code as a human security researcher would. Such reasoning works alongside those three practices and is not a substitute for them. That is how the README for Anthropic's Claude Security plugin for Claude Code describes Claude Security and its relation to existing security checks.